**`product_surface: "claude_projects"` on remote sessions**

In the Claude Compliance API for Claude Enterprise, `claude_projects` marks remote sessions from the new projects experience. A project's conversation and each of its threads run as one or more of these sessions. `claude_project_id` holds the project's ID (prefix `chan_`), `user` is the project's owner, and `agent_id` is `null`. A thread running on a user's machine can also come back as a local session, with no field connecting the two records.

```json
"agent_id": null,
"product_surface": "claude_projects",
"claude_project_id": "chan_01Hq7ZkXw3Tn5vB8mRc2LdPy"
```